`service.name` and the span kind are the two OpenTelemetry properties that distinguish an Anthropic SDK span from a Claude API span. They are needed because both spans for a request share one name, which makes the request look duplicated in a trace. A separate cause of doubling is another library that also traces the SDK. In that case, disable either that library's tracing or the SDK's, for example with `Anthropic(open_telemetry=False)` in Python.